**HTTP redirects in MCP webhook delivery**

HTTP redirects are off limits for webhook delivery requests in the Model Context Protocol Events extension (SEP-3415, created 2026-10-05, Final): a server POSTing to a callback URL MUST NOT follow them. The prohibition is part of SSRF prevention. Servers check a callback's resolved IP against a blocklist of addresses that are not globally routable, and a redirect can point at an internal address, which would bypass that check.